**Asana and Linear tasks from a brand audit**

With Asana or Linear connected, Claude can turn each high-confidence finding from a brand audit in Claude Cowork into a task. Each task holds the filename, the rule and the fix, so the audit ends in the team's tracker instead of a chat. A prompt for Asana:

```
Create an Asana task in the Brand Compliance project for every high-confidence violation, assigned to the asset owner, with the filename, the guideline, and the corrected value in the description.
```